**Retry rule for tool results**

The retry rule for tool results in Claude Managed Agents (beta) sessions with async tools covers three failures: a network error, a 429 status and a 5xx status. After any of them, the client repeats the request that carries the result. Two behaviors make this safe. The call goes on waiting until a result reaches it, and if it already has one, a second result changes nothing about the call.